**Q: When card declines spike, step one is lining them up with our latest deploy, right? I assumed Anthropic's oncall-kit example would say the same.**

It says otherwise. The fictional card-declines triage reference in anthropics/oncall-kit tells the responder to check the payment processor's status feed before correlating declines with the team's own deploys. An incident can coincide with a deploy and be blamed on it wrongly; in the example, two past incidents were misattributed that way. This ordering was an amendment: the processor-status check was moved ahead of deploy correlation after a failed replay, noted as "added after replay ❌, 2026-06-02". The resulting order puts scope first, upstream status second and the deploy timeline third. The incidents and date are sample data.